**Q: As a supervising professor, what protections should I expect to see in whatever my students get back from Claude for Law School Clinics?**

According to the plugin's README in Anthropic's claude-for-legal repository, every output from every skill includes four built-in safeguards. The first is an AI-assisted label saying the work requires student analysis and attorney review. The second is confidence indicators, such as `[UNCERTAIN: ...]`, used where the skill is genuinely unsure rather than guessing. Third come verification prompts, which name specific things to fact-check before relying on the output. The last is ethical reminders calibrated to the task. The README says these are designed to reinforce the clinical education model, in which the student does the thinking and the plugin does the heavy lifting around it.